**If I swap one step in a plan from the commerce-agents shopping agent, does it redo everything? And what happens when I say "buy"?**

It does not redo the plan. Under the `planning-goals` skill in anthropics/commerce-agents, a change to one step touches that step only. The rest stays as it was, including your earlier edits, and Claude re-presents the plan after the change. Once you say add, buy or check out, Claude is told to put in the set you named, which can be a step, an item or the whole plan, and to say in one line what went in. Nothing in the repository places an order or charges a card: `checkout` renders the cart for the host to complete.